The SignNow MCP server lets Claude carry out eSignature (electronic signature) tasks in a user's SignNow account. The user describes what they need in plain language, and Claude can then do four kinds of work: send signature requests, create documents from templates and pre-fill them, track the status of invites, and retrieve signed files.